**Q: I'm new to this. Once Filevine is hooked up to Claude, what kinds of things can it pull up for me?**

With the Filevine API Connector, Claude can retrieve and work with Filevine data. The Claude marketplace listing names five kinds in particular: projects, contacts, documents, notes and tasks. It adds that the connector also covers other supported Filevine resources and workflows, so those five are examples and do not make up the whole range. The word "supported" sets the limit, since the connector reaches the resources and workflows that it supports through the Filevine API.